**Example `managed-settings.json` for Claude Code**

The `managed-settings.json` below is a small organization-wide policy for Claude Code. It adds two `Read` deny rules, turns off `bypassPermissions` mode, and limits which permission rules from user, project, and local files and from `--allowedTools` apply.

```json
{
  "permissions": {
    "deny": [
      "Read(./.env)",
      "Read(./secrets/**)"
    ],
    "disableBypassPermissionsMode": "disable"
  },
  "allowManagedPermissionRulesOnly": true
}
```

One limit remains: with only `Read` rules in place, programs such as scripts and MCP servers are still able to open the denied files.